A developer building an internal coding assistant has been editing settings files by hand whenever his agent's permissions need to change, and he would rather make those changes from code.

The Python Agent SDK provides the `PermissionUpdate` dataclass for updating permissions programmatically. Its one required field, `type`, names the operation and takes one of six values: `"addRules"`, `"replaceRules"`, `"removeRules"`, `"setMode"`, `"addDirectories"` or `"removeDirectories"`. He can return updates from his `can_use_tool` permission callback in the `updated_permissions` list of a `PermissionResultAllow`:

```python
update = PermissionUpdate(type="setMode", mode="acceptEdits")
result = PermissionResultAllow(updated_permissions=[update])
```

Here `acceptEdits` is the mode that auto-accepts file edits. If `updated_permissions` holds more than 4,096 items, Claude Code treats the result as invalid and denies the tool call. Each update counts as one item, and so does each rule or directory inside it.